Moving a workload from direct Messages API calls to Managed Agents changes one thing for an organization whose Claude requests are prioritized under a capacity commitment: that prioritization is not offered in Managed Agents. The feature involved is service tiers, which includes Priority Tier. Its API support on the Claude API lists the Messages API as available, on select models, and Managed Agents as not available. Service tiers are legacy, and the commitments that unlock Priority Tier can no longer be purchased.